A change manager is reading a list of suggested first AI tasks for legal, finance, sales and other departments, and he wants to know what the tasks have in common before proposing them to team leads.

In Anthropic's Claude Cowork deployment guide, each of these starting points by function is a Level 1 entry point: a single, real deliverable that Claude produces against the team's actual files and systems. NDA review for Legal and variance analysis for Finance are two examples.

The guide explains the selection. These tasks were chosen because they convert quickly into Level 2 skills, which encode a workflow so that it is repeatable, once a team has run them a few times by hand. He can therefore tell team leads to run their task on real files several times first and turn it into a skill afterward.